Keeping secrets out of the repository is the advised protection during a CI security scan, because a rule denying `Read` leaves some shell commands unblocked. A deny rule can still be carried into the scan, but repository settings are not loaded, so it must be given as an argument. One example is `--disallowedTools "Read(./secrets/**)"`. The Claude Security GitHub Action accepts such an argument through its `claude_args` input.